**Does a newer model let me drop the beta header?**

*My teammate says event deltas in Claude Managed Agents are only beta on older models like `claude-sonnet-4-6`, and that moving to `claude-opus-5-6` means we can remove the header. True?*

Your teammate is mistaken. Event deltas, which let you render an agent's response text as a live preview while the model is still generating it, are in beta on every model. That includes both `claude-sonnet-4-6` and `claude-opus-5-6`. Whichever model the agent uses, the required beta header is `managed-agents-2026-04-01`. Removing it can break your stream requests: a request with no managed-agents beta header at all can get a 404 on the stream URL, and the session thread endpoints don't exist without the header.